Sixty seconds is the margin that the partner-built Zoom plugin's Node.js chaining example leaves before a Zoom access token expires. Once fewer than 60,000 ms remain, `getAccessToken()` stops returning the cached value and requests a fresh token. The expiry itself comes from the token response: `expires_in` is multiplied by 1000 and added to the current time in milliseconds. Token and expiry are both kept in memory, in an object called `tokenCache`.

```js
tokenCache.accessToken = data.access_token;
tokenCache.expiresAt = now + data.expires_in * 1000;
```